# Go/no-go script for opening Claude Cowork to a pilot group

Read each question aloud with the rollout team before a pilot group receives Claude Cowork. A "no" on an applicable item means that the launch waits.

**Part A: the Claude Desktop app**

After deployment, did the VM (virtual machine) image download? Did the app launch? Did the user authenticate through SSO (single sign-on)? All three need to be verified.

**Part B: a real task**

Has one user completed a real task from start to finish? A good Cowork task ends in a deliverable, for example a research memo, a formatted report, a financial model or a document. Ask the user two things: was this the output you expected, and did it come in the form you needed? A task counts as successful when both answers are yes. The same standard guides the enablement program, whose purpose is to shift people from chatting to creating.

**Part C: visibility**

Are the OTEL (OpenTelemetry) dashboards live, and is data arriving in them? OTEL carries real-time, event-level telemetry from Cowork sessions to the organization's SIEM (security information and event management) system or observability platform.

**Part D: plugins, if applicable**

Does the plugin marketplace hold at least the Anthropic plugins that are relevant to the pilot teams? Plugins provide repeatable workflows that an organization can curate.

**Part E: support**

Is the support channel live, and are the escalation paths documented?